Approval for the Cyber Verification Program, like approval for any other Anthropic program, is held by the end customer who received it. An end customer here is a person or company that uses Claude through another organization's product or platform. If that organization is yours, the approval isn't your platform's, even though the customer's Claude API requests come in under your organization.